**Once my vector database returns a match, what do I actually send to Claude?**

You send one prompt containing two things: the user's question and the most relevant text chunk that the vector database retrieved. Building that prompt is the final step of a retrieval-augmented generation (RAG) pipeline, the technique of finding relevant passages in your own documents and handing them to the model as context.

The embeddings, which are lists of numbers representing text, are used to find the closest chunk. The prompt carries that chunk's text. In the worked example from Claude Academy's course on Claude with Google Cloud's Vertex AI, the database returns a section about software engineering, and that section is combined with the question "How many bugs did engineers fix this year?" so that Claude can write an informed response.